Anyone looking for the steering events of the managed agent that reviews GP valuation packages and stages LP reporting in Anthropic's anthropics/financial-services repository will find them in a JSON file. Every managed-agent template in that repository ships with such a file, alongside a per-agent README covering its security tier and handoffs. For the Valuation Reviewer template, the file to open is its `steering-examples.json`.